"Switch to the new link" is one of the options that Claude's Personal Finance (beta, US only, Pro, Max, and Ultra plans) offers when it says a bank is already linked. The new sign-in replaces the old one, and Claude then reads only the accounts shared this time. Choose it to add an account or to fix a bank. A different option, "Keep it as it is," leaves the existing link in place and links nothing new.